Convertfile is a plugin in the Claude marketplace. It converts three kinds of files, namely a picture, a sound or a text file, and it explains how any conversion goes in the Convertfile app. The marketplace listing names its maker as "system operator" and offers an "Add to Claude" button for installing it.